An engineering manager, Helen, is evaluating Claude Code for her mobile team. She wants to understand how requests are logged on the server side. So far she has been piecing it together from forum posts and a colleague's recollection, and the accounts disagree.

There is an authoritative place to look. Claude Code is built on Anthropic's APIs, so the security controls of those APIs are the ones relevant to her question. Anthropic describes those API security controls, API logging procedures among them, in its compliance artifacts.

The artifacts are in the Anthropic Trust Center at https://trust.anthropic.com. Helen can drop her collection of secondhand notes, open the Trust Center, and read the compliance artifacts there for the details on logging and the other controls that apply to the APIs beneath Claude Code.